**Q: A developer's Claude Code spending cap vanished. Can I find a record of its removal?**

Check the Compliance API activity feed (`GET /v1/compliance/activities`) for `workspace_member_spend_limit_deleted`. That type records the deletion of a Claude Code spend limit, whether it was a per-member limit or the workspace default.

Three optional fields help you match the activity to the limit you're missing: `account_id`, `spend_limit_id` and `workspace_id`. Each is a string that may be null or absent. The `actor` field and the optional `created_at` come with the record. Don't confuse it with `workspace_spend_limit_deleted`, a separate type that is about workspace-level API spend limits and not Claude Code ones.